**Connecting Claude in Office with no cloud resources to create**

An organization that already runs an LLM gateway has nothing to provision before the Claude Office add-in can use it. The admin supplies a base URL and a token. Where that token goes depends on one condition: a token that differs from user to user is set through per-user config and stays out of the manifest. In the claude-for-msft-365-install setup wizard this is the gateway path, and the two values are named `gateway_url` and `gateway_token`.